**I assumed the Revolut X plugin for Claude only shows my own account stuff, like balances and orders. I'm new to this, so maybe I've missed something. Is there any market information in there too?**

There is. Besides account lookups, the Revolut X plugin lets Claude read live market data of five kinds: the market catalog, tickers, candles, order-book depth and public trades. So a request such as "show me the order-book depth and the public trades" falls within what the plugin can read. The plugin's listing in the Claude marketplace describes this market information as live, and Claude's access to it is for reading.